**Q: What can I actually do with members through Anthropic's organization API? Just a quick overview, please.**

Anthropic's organization API has a group of Users endpoints for managing an organization's members, and there are four operations, all living under `/v1/organizations/users`:

- List Users: `GET /v1/organizations/users`
- Get User: `GET /v1/organizations/users/{user_id}`
- Update User: `POST /v1/organizations/users/{user_id}`
- Remove User: `DELETE /v1/organizations/users/{user_id}`

List Users returns the organization's members, and Get User retrieves a single member by user ID. Update User changes a member's organization role, while Remove User takes a member out of the organization. The last three share one path and differ only in the HTTP method.